**Q: SAML sign-in to Claude for Government fails with "Invalid signature in response from identity provider." Do I need to upload new metadata?**

That depends on which cause applies.

- **Unsigned assertion.** Your provider must sign the SAML assertion, its statement about the signed-in user, once you save the SAML section. If it doesn't, set the provider to sign it. No change is needed in Claude for Government.
- **Certificate problem.** The provider's signing certificate has expired, or it isn't the one in your saved metadata. Renew the certificate if it expired, then have a tenant administrator paste the new metadata under **Connect with SAML**.

New metadata is needed only in the second case.